Non-zero is how Anthropic rates the chance that a prompt injection attack, meaning malicious instructions slipped into content Claude reads, affects an agentic task with internet access. That rating holds even with protections in place, among them content classifiers and model training. The product in question is Cowork, where Claude carries out tasks for members of Team and Enterprise organizations that still offer it separately from Chat. An owner turning Cowork on should therefore not treat Anthropic's safeguards as a guarantee against these attacks.